skill-creator is a plugin in Anthropic's GitHub repository anthropics/claude-plugins-official. It creates new skills, improves existing skills and measures skill performance. The plugin ships a reference file, `skills/skill-creator/references/schemas.md`, which defines the JSON schemas that skill-creator uses. Among them are `evals.json` (a skill's evals), `history.json` (version progression in Improve mode), `grading.json` (the grader agent's output) and `metrics.json` (the executor agent's output).